Before shipping a maths-practice game, a Go developer wants to know exactly how his addition function's arguments will be described to Claude. He never wrote that description by hand; he only tagged a struct.

In the Claude Go SDK's tool runner (beta), `toolrunner.NewBetaToolFromJSONSchema` generates the tool's `input_schema` from the handler's input struct. Take this one:

```go
type CalculateSumInput struct {
	A int `json:"a" jsonschema:"required,description=First number"`
	B int `json:"b" jsonschema:"required,description=Second number"`
}
```

The resulting `input_schema` is:

```json
{
  "type": "object",
  "properties": {
    "a": { "type": "integer", "description": "First number" },
    "b": { "type": "integer", "description": "Second number" }
  },
  "required": ["a", "b"]
}
```

Field `A` appears as `a` because of its `json:` tag. Go's `int` turns into `"integer"`, the `description=` text is carried over, and `required` in the tag puts the name into the `required` array.